A Reader role assignment made outside the Verification Portal's commands, for example in the Azure portal, can keep a Microsoft Azure subscription at “Couldn’t verify access” while you link it on Claude Platform. The repair has two parts. Delete the assignment that gave Anthropic's app the Reader role. Then have an owner of the subscription run the second of the Verification Portal's two commands again.